**Q: My Bedrock agent connects to an MCP server with a lot of tools, and I'd rather not list each one in Terraform. Is there a server-wide setting in `anthropic_beta_bedrock_agent`?**

A: There is: `tools.mcp_toolset.default_config`, the default configuration for all tools from that MCP server. In this resource of the Anthropic Terraform provider, which represents a Managed Agents agent on Amazon Bedrock, the block has two attributes, both optional. The Boolean `enabled` sets whether tools are enabled by default, and `permission_policy` sets the default permission policy for tools from the server.

```terraform
mcp_toolset = {
  mcp_server_name = "example_server"
  default_config = {
    enabled           = true
    permission_policy = { always_ask = {} }
  }
}
```

Individual tools that need different treatment go in the `configs` list, whose entries override these defaults.